**A seasonal timeline from the content-strategy boutique example**

Anthropic's Small Business plugin illustrates its content-strategy skill with a sample vintage clothing boutique. The plan rests on 18 months of QuickBooks sales data, on revenue as the owner's chosen metric, and on the owner's description of the year: "We peak April–May and November–December. Dead in July–August." The example's brief schedules seasonal content ahead of the season it targets.

- **May/June.** Clearance content is planned for these months, before the July–August slowdown, with a "Summer refresh" angle for lighter pieces.
- **Early July.** The "Seasonal opportunity" part of the brief suggests considering a flash sale to drive traffic during the slow season.
- **Mid-July.** The "Recommended offers" part lists a flash sale at 15% off slower items to build July traffic.
- **October.** Gift guides are featured ahead of the year-end peak.
- **Q4.** Vintage accessories, a declining category, may be paused until this quarter. Bundling them is the alternative.
- **November–December.** Leather jackets are positioned as holiday gifts (luxury, timeless).
- **Holiday season.** Vintage hats, only 3% of revenue, may be paused until this point and return in Christmas styling posts. The brief's other two options for hats are bundling them with the bestselling jackets and offering 20% off to test demand.

Two further recommended offers carry no date. One is a bundle of jacket, tee and belt sold as a styled outfit at a 5–10% bundle discount. The other is a free perk, in which the first buyer gets a free styling guide or cleaning cloth.